**Could someone paste a working curl command for deleting one of my org's webhook endpoints on the Claude API? I'm not using an SDK, just a shell.**

Set `WEBHOOK_ENDPOINT_ID` to the ID of the endpoint and `ANTHROPIC_API_KEY` to your key, then run:

```bash
curl https://api.anthropic.com/v1/organizations/webhooks/$WEBHOOK_ENDPOINT_ID \
    -X DELETE \
    -H 'anthropic-version: 2026-10-21' \
    -H 'anthropic-beta: webhooks-2026-10-07' \
    -H "Authorization: Bearer $ANTHROPIC_API_KEY"
```

This calls the Delete Organization Webhook Endpoint method, which is in beta. Leave the `anthropic-beta` line in, because the request returns `404` without it. You'll also get `404` until Anthropic has turned organization webhook endpoints on for your organization, and the feature isn't available to organizations with HIPAA readiness enabled. Success returns HTTP 200 with `type` set to `webhook_endpoint_deleted`.